A claims coding specialist has read a regional Medicare policy but still cannot tell which modifiers and bill types go with the service. That kind of guidance lives in Articles, the billing and coding guidance documents related to Local Coverage Determinations (LCDs). LCDs are regional policies by Medicare Administrative Contractors.

Two tools in the CMS Coverage MCP connector handle Articles, as described in the Healthcare MCP Tool Reference that ships with Anthropic's Prior Authorization Review Skill in the `anthropics/healthcare` repository. `cms_search_articles` searches these guidance documents. `cms_article_details` returns the complete details of an article, with codes, modifiers, bill types and revenue codes. The specialist searches for the relevant article with the first tool and then opens it with the second to read its modifiers and bill types.